**Q: Before our editor hits publish, we like to check the audience limits we've proposed for replies and quotes on Bluesky. Is there a skill from Automations.app that helps with that?**

Yes, `bluesky-conversation-boundary-review` does this job. It belongs to the Bluesky Posts Skills plugin by Automations.app, and it reviews proposed audience boundaries for replies, threads and quote-posts before a human publishes. The skill also distinguishes currently observed controls from preferences. In other words, a control that has been observed as currently in place is treated separately from a boundary that your team would merely like to have. Publishing remains with a person, such as your editor.